**Q: The main argument for my MCP proposal is that current models struggle without it. How will that be judged?**

Expect it to be tested against "capability over compensation," one of the Model Context Protocol (MCP) design principles. When a proposal exists primarily because current models struggle without it, the question asked is whether models will outgrow the need before MCP can shed the added weight.

The timing is what matters: models improve faster than protocols evolve, and removing something from MCP is nearly impossible, so a workaround can outlast the problem it solved. Address in your proposal how long the need is likely to last. Optional context that weaker models use and stronger ones ignore is viewed differently, as costing nothing.